The term Sealed Safety Data came with Enterprise Frontier Safeguards (EFS), launched in beta on November 23, 2026. It refers to encrypted copies of prompts and responses. Under EFS, those copies go to a bucket in the customer's own cloud account, and Anthropic doesn't retain the prompts and responses. A workspace on Anthropic-managed storage isn't on EFS, since Anthropic is the party storing that workspace's Sealed Safety Data.